A network engineer named Tomás is mapping the connections of the containers that run his company's Claude Code work. He knows that they send traffic to a gateway machine, and he wants to label that link with everything that crosses it.

The gateway is the self-hosted Agent Proxy. Each container is a runner, which registers with Anthropic and takes a session, the Claude Code process that does the work. The link from a runner and its session to the proxy carries:

- the session's requests, including its Anthropic API calls
- HTTPS clones, when the runner doesn't use Anthropic-managed git
- by default, the runner's own registration and polling

Tomás had planned to draw registration and polling as a direct line from the runner to Anthropic. With the default behavior, he draws them through the proxy instead.